**Telling workspaces apart when the issuer isn't enough**

Sometimes the issuer URL in an identity assertion (the signed JWT Claude sends to a connector's authorization server) doesn't point to a single customer tenant. Enterprise Managed Auth, offered on Claude Team and Enterprise plans, covers this by letting the assertion carry the developer's ID for the customer's workspace. An administrator supplies that ID, in Claude when Claude issues the assertion, or in the identity provider if the provider issues it and offers such a field. The value passes through unverified by Claude, so it is fit only for selecting a workspace. The claim that carries it is `aud_tenant`.